Runway Ads is used by Runway for its own marketing. According to Runway, it now produces about 900 ads a week, up from 77, with twice the return on ad spend, 34% higher conversion and 41% lower cost per subscriber. That is roughly 12x the weekly ad output. Runway attributes more than $100M in additional annual recurring revenue directly to its performance marketing.